Suggesting that Anthropic endorses, sponsors, or partners with a developer requires Anthropic's approval, given in writing and in advance. The rule covers any statement about the Anthropic Services by a developer who submits an MCP server, plugin, app, Skill folder, or other software to an Anthropic directory. Alongside it runs a standing duty to follow Anthropic's Trademark Guidelines. Both requirements belong to the Anthropic Software Directory Terms.